A video-rendering company moves its agent's script execution from Anthropic-run containers to its own cluster. The platform lead needs a list of the security chores that come with the move.

With Claude Managed Agents (beta), switching from `config.type: "cloud"` to `config.type: "self_hosted"` keeps the agent loop at Anthropic and puts tool execution on your infrastructure. The operator then owns:

- **Container hardening:** run non-root, use a read-only root filesystem and drop capabilities.
- **Sandbox egress restriction:** no default limit exists.
- **Environment key custody and rotation:** this covers `ANTHROPIC_ENVIRONMENT_KEY`, the credential for the environment's work queue.
- **Least privilege** for the process that executes tools.
- **Log retention and redaction.**

The environment offers no settings for the container or its network. Its entire config is `{"type": "self_hosted"}`, with no pool, capacity or networking sub-fields.